At a 3D-print farm, an operator asks Claude to open a printer profile that was deleted when the machine was sold. The developer's handler throws an exception, the chat freezes, and Claude never learns what went wrong.

Claude reaches these profiles through the text editor tool (`str_replace_based_edit_tool`), whose commands run in the farm's own application. When Claude tries to view or modify a file that doesn't exist, the application should answer with an error result in the next Messages API request. It travels in a `user` message as a `tool_result` block:

```json
{
  "role": "user",
  "content": [
    {
      "type": "tool_result",
      "tool_use_id": "toolu_01A09q90qw90lq917835lq9",
      "content": "Error: File not found",
      "is_error": true
    }
  ]
}
```

`tool_use_id` carries the `id` of Claude's `tool_use` block, `content` holds the message, and `"is_error": true` marks the call as failed. "Error: File not found" is an example wording for this case.